**Glossary: terms for platforms running EFS with customer-held storage**

Each entry describes a term used with Enterprise Frontier Safeguards (EFS) on Claude Platform when a platform's customer holds the bucket.

**External Storage.** What the Admin API calls registered buckets. A call to `GET /v1/organizations/external_storage` returns a customer's registered buckets, narrowed by the `user_profile_ids[]` filter, which takes no more than 10 IDs.

**Empty filter entry.** A blank value in `user_profile_ids[]`. It selects the storage that the organization making the call holds itself.

**Linked workspace.** A workspace bound to one customer's user profile. If it already exists, the platform can enable EFS in it with the Admin API and a credential that can attach storage, with the exception described next.

**Legacy zero data retention (Legacy ZDR).** A workspace on Legacy ZDR cannot have EFS turned on. The platform creates a new linked workspace for that customer and moves the customer's traffic into it.

**`baa_confirmation_required`.** A result that the request attaching the bucket can return. The platform then creates a new linked workspace in the Claude Console instead of continuing with the existing one.

**`o-xxxxxxxxxx`.** The placeholder for Anthropic's AWS organization ID in the documentation's copies of the seven-role CloudFormation template and Terraform file for Amazon S3. Those copies exist so that each role's full policy can be reviewed, and they are never deployed.

**Test setup.** The check that an Amazon S3 setup fails when it was made from those review copies. The deployment steps in both files' headers are no reason to deploy the copies, and their trust policies are not to be copied elsewhere.